Claude Opus 5.5, when used for financial planning, synthesizes across all of the financial documents a user provides before it builds anything. It links variables that most calculators handle in isolation, including tax brackets, withdrawal sequences (the order in which money is drawn from accounts) and the timing of Social Security benefits. Opus 5.5 then reasons through the way those variables cascade into one another over decades.